The kennel manager at a pet boarding business approved a request to move a dog to a larger run, yet the booking database never changed and the agent seems to be waiting. The function that edits bookings lives in the business's own backend.

In Claude Managed Agents (beta), such a function is a custom tool, and your application runs custom tools itself. Sending a `user.tool_confirmation` event with `result` set to `"allow"` grants permission for the call but executes nothing. After allowing an `agent.custom_tool_use` call whose `evaluated_permission` was `"ask"`, the backend must run the function and send its custom tool result to the session. Until it does, the call is still outstanding: a `session.status_idle` event with `stop_reason.type` of `requires_action` lists custom tool calls that need a result in `stop_reason.event_ids`. Skip any call that closed before you ran it, such as after an interrupt.